# How PreToolUse hooks and permission rules interact in Claude Code

Claude Code decides whether a tool call may run partly through permission rules, which pre-approve (allow), refuse (deny), or require approval for (ask) specific actions. Hooks add a second mechanism: custom shell commands that you register so that permissions are evaluated at runtime.

A PreToolUse hook runs before the permission prompt appears. Its output can deny the tool call, force a prompt, or skip the prompt so that the call proceeds. Calls to the `EndConversation` tool are an exception, because they skip PreToolUse hooks.

A hook's power is uneven: it is better at stopping calls than at releasing them.

**Releasing a call.** Claude Code evaluates deny and ask rules whatever the hook returns. A matching deny rule blocks the call, and that includes a deny rule from managed settings. A matching ask rule still prompts after the hook returned `"allow"` or `"ask"`. This deny-first precedence applies to hooks in settings files and to hooks in a plugin's `hooks/hooks.json`.

Three more kinds of call keep their prompt when a hook returns `"allow"`:

- MCP tools marked `requiresUserInteraction`
- reads from network paths
- connector tools that your organization set to `ask`, in sessions where that setting reaches Claude Code

**Stopping a call.** A blocking hook outranks allow rules. When a hook exits with code 2, the tool call stops before Claude Code evaluates any permission rule, so an allow rule that matches the call never gets the chance to let it through.